The draft-content skill, from the marketing plugin in Anthropic's anthropics/knowledge-work-plugins repository, handles brand voice in two ways. If the user has a brand voice configured in their local settings file, Claude is to apply it automatically and inform the user that brand voice settings are being applied. If there is none, Claude is to ask: "Do you have brand voice guidelines you'd like me to follow? If not, I'll use a neutral professional tone." Whichever tone results, specified or default, is to be applied consistently throughout the draft.